Hannah, a data analyst, does most of her work in Python notebooks. She understands the idea of one AI agent looking things up, but she cannot see how people get from there to several agents working together, and she wants lessons in a format she already uses.

The Claude Cookbook has an Agent SDK series that covers this path for the Claude Agent SDK. The series is a sequence of recipes, and every recipe is a Python notebook. It opens with a simple research agent and progresses to sophisticated multi-agent systems. Hannah can begin with the first notebook, the one-liner research agent, and work forward through the sequence toward the multi-agent material she is curious about.